The Admin API's create-workspace call on Claude Platform produces an Enterprise Frontier Safeguards (EFS) workspace linked to a customer when it is made with a credential that can attach storage and sets these fields:

| Field | Value |
| --- | --- |
| `user_profile_id` | The customer's user profile ID |
| `safeguards_storage` | The customer's registered bucket |
| `transcripts_storage` | That same bucket |
| `external_key_id` | The customer's key, if one was registered |

This setup is for customers who hold their own Amazon S3 or Google Cloud Storage bucket.